An internal gateway at a robotics company translates Claude API failures into hints. It maps a 400 `invalid_request_error` about data retention to "check your workspace's retention setting." When a team tries Claude Mythos 5.1, that hint never appears, and they see a 404.

Claude Mythos 5, 5.1 and 5.2 are Covered Models, which require 30-day data retention unless the organization qualifies to use them with zero data retention. Other Covered Models, such as Claude Opus 5.6, return the 400 when the requirement isn't met. Claude Mythos models return a 404 `not_found_error` instead.

That 404 has a second possible cause: the organization may have no access to the model. The gateway's hint for Claude Mythos 5.1 should therefore give the steps in order. Ask the account team to confirm access first, and turn on retention only afterward.